Claude Tag's identity model has it act as itself by default. In a Slack channel it uses its own service accounts: the Claude app in Slack, the Claude GitHub App on code, and the service account you provisioned in every other tool. The requester's own access isn't used for the channel's shared work. As a result, every action taken through the channel's connections is attributable to Claude Tag, which keeps audit clean, and least privilege becomes a decision made when each tool is connected.